# The AI-native software development lifecycle: scope and controls

The AI-native SDLC playbook is a Claude Academy course about the software development lifecycle (SDLC). It closes on a claim about scope: models and harnesses have advanced far enough that an organization can transform its entire lifecycle, and not only the way it produces code.

Two commitments shape that transformation. Human judgment stays central to the process, and the approach takes into account the governance and regulation requirements that large enterprise organizations have. The playbook's material comes from practice, since it consolidates many of the real best practices that Anthropic's Applied AI team executes every day for customers.

For a platform team, the playbook translates these ideas into a set of controls to establish, given in roughly the order of rollout:

1. Claude Code setup for the organization
2. Settings and their precedence
3. Server-managed settings
4. Permissions
5. Sandboxing
6. Hooks
7. Skills
8. Plugins and private marketplaces
9. Managed MCP
10. Enterprise deployment
11. Enterprise network configuration
12. Monitoring and the analytics dashboard
13. The Compliance API
14. The security model

The sequence is approximate rather than strict. Its starting point is explicit, however: organization setup for Claude Code comes first, and the playbook describes it as the admin decision map.